Anthropic's Claude Ship announcement, dated November 23, 2026, reported results from the company's own Claude Code team while describing Code Review, the part of Claude Ship that reviews pull requests. On that team, merged pull requests more than doubled from June to September, and the share of them that were reverted fell by more than 40%. Anthropic noted that Claude's review is one layer of a broader process on that team.